Bigdata.com in the Claude marketplace is built for investors, analysts and portfolio managers. The work it is meant for includes stock research, earnings previews and recaps, pre-FOMC briefings, competitor tracking and due diligence. FOMC stands for the Federal Open Market Committee of the U.S. Federal Reserve. On getting started, Bigdata.com's listing says: "Connects in seconds, no setup."